**Q: Does the Public Holdings connector for Claude only cover stocks?**

No, it reaches further than that. Public Holdings, the connector that brings a Public investment portfolio into Claude, covers four asset classes: equities, options, bonds and crypto. Across those four, it lets you do three kinds of things from inside Claude: check your holdings, research assets, and preflight trades ("preflight" is the listing's own word for that third activity). Someone who holds both bonds and crypto at Public is therefore covered by the same connector as someone who holds only equities.